Legal precision, as a success criterion for Claude's legal summaries, requires that terminology and references to statutes, case law, or regulations be correct and aligned with legal standards. Factual correctness is a separate criterion with a different target. It asks that the summary accurately represent the facts, legal concepts, and key points found in the document being summarized.